**Q: I'm moving an app to Claude Opus 5.6. Does Claude Code have anything built in that knows about migrating to the new models?**

Use the `/claude-api` skill. Claude Code 2.1.354 (December 21, 2026) updated it for Claude Opus 5.6 and Claude Sonnet 5.6, adding migration guidance and prompting guidance. You invoke it as a slash command in a session:

```text
/claude-api
```

The same update made the skill offer a one-line install of the `ant` CLI. That install was offered for Linux, WSL and macOS. If your copy of the skill doesn't cover the 5.6 models, run `claude --version` and compare the result with 2.1.354.